The dated ID format on Amazon Bedrock (`bedrock-runtime`) covers Claude models from before the 4.6 generation:

```text
anthropic.claude-{name}-{major}-{minor}-{YYYYMMDD}-v1:0
```

It starts with `anthropic.`, includes the snapshot date as `YYYYMMDD`, and ends with `-v1:0`. Claude Haiku 4.5 is written `anthropic.claude-haiku-4-5-20251001-v1:0`. To call a model that has such an ID, add an inference profile prefix, such as `global.` or `us.`, to the front of it.